**Memory in Claude**

Memory is what Claude remembers about a user across conversations, such as their team, their projects and how they like to work. It fills in as the user goes. The user can read or edit it at any time. If Memory isn't on yet, it is turned on in Settings. It is one of the features that let each conversation start where the last one left off.